**Rewriting an agent's description through AWS**

Setting an agent's description to "updated" from Claude Platform on AWS takes a region, AWS credentials, a workspace ID and the agent ID. Sending `version` guards against concurrent overwrites, since a mismatch rejects the request.

```bash
curl https://aws-external-anthropic.$AWS_REGION.api.aws/v1/agents/$AGENT_ID \
    -H 'Content-Type: application/json' \
    -H 'anthropic-version: 2026-10-21' \
    -H 'anthropic-beta: managed-agents-2026-04-01' \
    --aws-sigv4 "aws:amz:$AWS_REGION:aws-external-anthropic" \
    --user "$AWS_ACCESS_KEY_ID:$AWS_SECRET_ACCESS_KEY" \
    -H "x-amz-security-token: $AWS_SESSION_TOKEN" \
    -H "anthropic-workspace-id: $ANTHROPIC_AWS_WORKSPACE_ID" \
    -d '{"description": "updated", "version": 1}'
```

This is the beta Managed Agents Update Agent endpoint.